An investment committee member is tired of receiving separate attachments for comparables, debt modeling and past deals, with no clear proposal and no way to see where the numbers came from. When Claude values a deal through its Databricks connectors, its last step might be synthesis.

By then Claude may have gathered comparables with Genie (plain English to SQL), leverage scenarios from the organization's custom Unity Catalog functions, and precedents from AI Search (semantic search over indexed documents). Claude might combine these into a valuation range, a recommended capital structure and relevant precedents. Ideally, the reply is a report that states the valuation range and a recommended offer price and cites the sources that led to the recommendation. This describes a possible workflow and an ideal result, so an individual reply may differ.